**Q: I'm new to the Claude API. How are the models priced, and what does "MTok" mean?**

MTok stands for one million tokens. Claude API model prices are quoted in US dollars per MTok, so a rate of $5 / MTok means you pay $5 for every million tokens in that category.

Each Claude model has five rates:

- base input tokens
- 5-minute cache writes
- 1-hour cache writes
- cache hits and refreshes
- output tokens

The three cache rates cover writing a prompt prefix to the prompt cache and reading it back. Claude Opus 5 shows the pattern: $5 / MTok base input, $6.25 for 5-minute cache writes, $10 for 1-hour cache writes, $0.50 for cache hits and refreshes, and $25 for output.